**Q: I'm new to managing Claude Desktop. Our people used Claude.ai before and want their old chats. Is there a setting for that, and can the app nudge them to do it?**

Both are handled by `claudeAiImport`, an object key in Claude Desktop on 3P (third-party deployments) since version 1.10628.0. It lets users import Claude.ai chats and projects, plus earlier Claude sessions on the device. It has five child attributes: `enabled`, `allowedOrganizationUuids`, `automatic3pImport`, `exportEnabled`, and `bannerBehavior`.

The nudge is `bannerBehavior`, a prompt to import on a new chat or task that appears only if import is enabled. Its values are `off`, `detect` (the default, which prompts if earlier Claude sessions are found), and `show` (always prompts).

```json
{
  "claudeAiImport": { "enabled": true, "bannerBehavior": "show" }
}
```